Niklas Gustavsson of Spotify described how the return on investment (ROI) discussion around AI tooling had shifted, speaking with Anthropic's Boris Cherny on Office Hours. At first the discussion was fairly easy, he said, because Spotify could see such large improvements. As maturity grew and costs improved, he thought expectations for the precision of ROI estimates were going up as well. He gave this as the reason Spotify was trying to improve how it does that type of measurement.